A CFO is deciding whether a board-level forecast built with Claude can go out without a person checking it. Anthropic's own February 5, 2026 article on Claude Opus 4.6 for finance advises against skipping that review. While it said the model and the updated products make a new range of tasks possible, it also cautioned that AI for finance remains an active frontier. Users should continue to review Claude's outputs to make sure they meet their specifications, and human judgment remains essential, particularly for high-stakes work. A board forecast is high-stakes work, so under that guidance someone on her team reviews what Claude Opus 4.6 produced before it is sent.